**MCP events in Claude Code (public beta)**

MCP events is a Claude Code feature that lets Claude subscribe to an event offered by a connected Model Context Protocol (MCP) server, such as a finished build, and begin working when the event arrives. The feature is in public beta, may change, and needs Claude Code v2.1.345 or later. Subscribe only to events from servers you trust. An event can hold text that other people wrote to steer Claude, an attack called prompt injection, and Claude can act on the event with your current permissions while you're away.